After a rebrand, a dog-walking marketplace still has a Claude Platform on AWS workspace named after the old product, an unused one from a pilot, and none yet for its new cat-sitting feature. The developer assigned to tidy up signs in to the Claude Console as Developer and wonders where to make the changes.

Creating additional workspaces, renaming one, and archiving one can each be done in three places:

1. The **Workspaces** page of the AWS Console.
2. The Admin API workspace endpoints, which suit scripts and don't require the `anthropic-workspace-id` header.
3. The **Workspaces** page of the Claude Console, where these actions need the Admin role.

The third route is closed to her Developer session. She can use the AWS Console page or the Admin API, or sign in again as Admin if her IAM policy lets her select that role.